"What if it changes a live campaign before I've seen it?" asks Helen, who owns a dental practice and is wary of letting software touch accounts that spend her money.

The listing for OG Ads Manager, a plugin in the Claude marketplace, addresses the question directly: "Every change to an ad account, a website or public content returns a preview first and applies only after you confirm." A change that Helen asks for comes back as a preview, and it takes effect once she has confirmed it.

The rule has stated exceptions. According to the same listing, connection links, support reports and data reads run without a preview. If Helen pulls performance data through OG Ads Manager, no preview step appears. If she edits a campaign, a web page or public content, she sees the preview and decides whether to confirm.